**Is `TERMINFO` always `/etc/terminfo` in a sandbox image for self-hosted Claude Managed Agents workers? We're switching our base from Alpine to Ubuntu.**

No. The variable must name whichever directory contains `d/dumb`, the terminal description that the worker's `bash` reads. `/etc/terminfo` is right on Alpine with `bash` installed. On another base, such as Ubuntu or Debian, the file is under `/lib/terminfo` or `/usr/share/terminfo`, so look for it and use the one that has it.

Put that directory in two places. If the file is under `/usr/share/terminfo`, the Dockerfile lines become:

```dockerfile
ENV INPUTRC=/etc/inputrc TERMINFO=/usr/share/terminfo HISTFILE=/dev/null
RUN test -r /usr/share/terminfo/d/dumb
```

The `RUN test` line is a guard: the build stops if the file isn't there.